**I keep hearing that Pratham's teaching methods have real research behind them, not just testimonials. Is that true?**

Yes, according to the Claude case study on Pratham, the education nonprofit founded in India. It reports that Pratham's methods have been validated through more than 10 randomized controlled trials, and that some of those studies came from MIT's J-PAL. The case study also says the World Bank has recognized the Pratham method as one of the best investments in education. Both points describe the standing of Pratham's methods in general. They are background to the case study's main topic, which is the practice assessment system that Pratham built with Claude.